A workplace-technology coordinator at an engineering firm is clearing old Claude logins before laptops are swapped. For one employee the call comes back as `403`, and she notices that this person's role is `managed`.

The Claude API's Sign Out User endpoint (`POST /v1/organizations/users/{user_id}/sign_out`) returns `403` with the code `cannot_sign_out_managed_member` when the member has the `managed` role and the API key or token used cannot sign them out. The code is the value of `error.details.error_code` in the response body. She does not need to guess at a fix, because the error message says which keys and tokens can perform the sign-out. She reads it and repeats the request with one of those credentials.

As with every call to this endpoint, which is in beta for Claude Enterprise organizations, the request must send `anthropic-beta: admin-user-sign-out-2026-10-08`.